Receiving Zoom events in real time over a WebSocket is the middle of a longer sequence. Two steps come before it: obtaining an access token through Server-to-Server (S2S) OAuth, then opening the socket using that token. Two follow it: dealing with disconnects by reconnecting, and closing the socket once the work is finished. This five-step order is the "Connection Lifecycle" laid out in `connection.md`, the WebSocket guide of the Zoom plugin in anthropics/knowledge-work-plugins.